**Direct and indirect edits under preserved thinking**

A harness is the code that assembles requests to the Claude API across a conversation. On models with preserved thinking (Claude Fable 5.2 and 5.1, Claude Mythos 5.2 and 5.1, Opus 5.5 and later, Sonnet 5.5 and later, and Claude Haiku 5.5), a replayed `thinking` block is valid only while the system prompt, the tool set and the earlier messages match what produced it. Anything that alters those parts between two requests is an edit.

A *direct* edit is visible in the harness code: it truncates old turns or re-renders the system prompt with the current date. An *indirect* edit has the same effect on the comparison, but no line of harness code performs it. Three sources deserve attention.

- **An unpinned MCP tool list.** When the tools come from an MCP server and the list is not fixed for the conversation, two requests in the same conversation can carry different tools.
- **A URL.** The address in a message stays the same while the bytes behind it change.
- **A proxy.** A component between the harness and the API can alter what the check compares.

The distinction matters at Step 0, the opening step of a preserved-thinking migration. That step begins by asking whether the harness changes earlier turns, the system prompt or the tool list, and indirect changes count as fully as direct ones. A "no" is valid only after the MCP connections, the URLs and the proxies have been considered too. When the answer is still no, the migration stops at that point, and the right outcome is a plain statement that nothing needs migrating.